Optilogic's Claude Marketplace listing states who the supply chain platform is best for. It names S&OP/IBP leaders (sales and operations planning, integrated business planning), network design teams, transportation teams, supply chain modelers and analysts, and operational planners. Executives are included as well, specifically those who want a straight answer to a "what if" question without needing modeling expertise.